**Q: I'm new to target discovery. If I look up a gene through the Amass Connector, what sort of information comes with it?**

Gene data sits in GeneCore, one of the six datasets, or Cores, in the Amass Connector. Its Claude marketplace listing puts GeneCore at 42K+ human genes. Amass says those genes are enriched with target intelligence, druggability, clinical evidence and tractability. DepMap essentiality and safety liabilities are included as well. GeneCore also carries cross-links to drugs, trials and publications, which connect a gene to records of those types. Drug and target discovery, along with gene, target and biomarker exploration, are workflows the listing names for the connector.